**Timeline: `log_keys` before, during and after a planned rotation**

Suppose ECDSA key A signs the checkpoints of an organization's Access Transparency transparency log (beta), and Anthropic plans to replace it with ECDSA key B. The letters are placeholders. Checkpoints are the signed statements that commit to the log's entries, and this Compliance API request shows which keys verify them:

```bash
curl --fail-with-body -sS \
  "https://api.anthropic.com/v1/compliance/transparency_log/keys" \
  -H "x-api-key: $ANTHROPIC_COMPLIANCE_ACCESS_KEY" \
  -H "anthropic-version: 2026-10-21"
```

Beside `type`, which is `transparency_log_keys`, and `origin`, the response has the array `log_keys`. Every entry gives `verifier_key` (`<origin>+<key_hash>+<base64 key>`), `key_hash`, `fingerprint`, `algorithm` and `public_key`, the last as base64 DER `SubjectPublicKeyInfo`.

| Stage | Signs new checkpoints | First ECDSA entry | Also listed |
| --- | --- | --- | --- |
| Before the announcement | A | A | None of these two |
| Rotation planned | A | A | B |
| After the cutover | B | B | A |

The table follows from the ordering rule. For each algorithm, the key that signs new checkpoints leads, and the remaining keys come after it, newest first. All ECDSA keys precede the keys of other algorithms. At no stage is the array empty.

In the middle stage B is visible but has signed nothing. The cutover then happens at one checkpoint, and from there on B signs in place of A. Because A remains listed, a checkpoint that a verifier saved while A was signing still verifies afterward.

Adding a key runs on a different schedule. The current key is not replaced, since the new one signs beside it, and `log_keys` lists the new key after it starts signing, not ahead of time.